**Help desk replies: OAuth sign-in through an MCP tunnel connector**

Members of a Claude Enterprise organization report two different sign-in problems with connectors that use an MCP tunnel. Both can involve the Tunnel OAuth configuration, the settings in claude.ai that tell Claude which OAuth endpoints to use. For research preview tunnels, the fixes apply only on release 3.0.0 or later.

**Report: "I clicked connect and landed on a tunnel address that won't load."**

*Reply to the member:* Your browser was sent to an address it can't reach. We're pointing it at a sign-in URL that it can.

*Internal action:* Choose how Claude finds the endpoints and use that method. If the connector has a Tunnel OAuth configuration, set **Authorization endpoint** to a sign-in URL that members' browsers can reach.

**Report: "I signed in fine, but the connector never connects."**

*Reply to the member:* Your part worked. The usual cause is a token endpoint that Claude can't reach. You'll have to connect again once we finish.

*Internal action:*

1. Route the authorization server through the tunnel.
2. Working with an Owner (Owner or Primary Owner), enter the route's tunnel hostname in **Token endpoint**, and in **Registration endpoint** if one is set.
3. Have someone sign in while you watch the tunnel proxy's log. Close the ticket only when the log shows the token request arriving and the authorization server answering it.